Four steps take a new Claude skill from an idea to edited content. The author first understands the skill through concrete examples, then plans its reusable contents, then initializes it, and then edits it. These are Steps 1 through 4 of the Skill Creation Process, and packaging and iteration follow them. The sequence comes from the skill-creator guide, which Anthropic's plugin-dev plugin keeps in the anthropics/claude-plugins-official repository as `skill-creator-original.md`, a reference file of its skill-development skill.